Elena's first Model Context Protocol (MCP) server advertises her team's Git conventions with just an address, a name and a description, yet the agent applications she tests refuse to load them.

Her entry lacks `resources`, which the MCP Skills Extension (SEP-2640, a Final-status proposal created 2026-04-23) makes REQUIRED on every skill entry. A skill is a directory with a `SKILL.md`, and `resources` takes one of two forms: an array of `{uri, digest, size}` triples covering `SKILL.md` and every supporting file, or the string `"dynamic"`. With the digest abbreviated, her single-file skill needs:

```json
"resources": [
  {
    "uri": "skill://git-workflow/SKILL.md",
    "digest": "sha256:a1b2c3d4...",
    "size": 2314
  }
]
```

The array is the unit of content that a host application verifies and that a user's approval binds to. An entry with no `resources`, or with any other value, is invalid, and hosts MUST NOT load it.